The internal-investigation skill in the employment-legal plugin of Anthropic's claude-for-legal repository asks at intake whether the respondent, the complainant or any anticipated witness is represented by a union or covered by a collective bargaining agreement. A yes flags the matter for Weingarten research. The skill's reason is that representational rights at investigatory interviews may apply and change the interview protocol.